**Q: I assumed that whatever deck Claude builds for me is a solo draft, and that my manager's feedback would have to go through me. Is that how it works?**

No. The decks and documents Claude creates for sales work can be finished with your team. Your manager or your sales engineer has two ways to contribute: they can edit a slide themselves, or they can leave a comment asking Claude to make a change. Take a quarterly territory review that Claude builds from your CRM. Your manager can comment on each slide before the meeting, and a sales engineer can correct a slide directly, so you don't have to collect every request and retype it.